Time to last token (TTLT) is how long a Claude API call takes to deliver its entire response, and the Claude Cookbook's latency eval adds up the TTLTs of a task's calls to get the task's seconds. Time to the first visible token is estimated from the task's first call only. The eval takes the moment that call returned its first token, with a thinking token counting, then adds the time the call spent thinking. That thinking time is approximated as the call's thinking tokens divided by its output speed.